Protected health information (PHI) must stay out of Claude's scientific research tools, and only members who don't use PHI in Claude should be given access to them. The reason is that a Business Associate Agreement (BAA) doesn't cover these tools, the files added to them, or the code Claude runs on Anthropic's servers. This rule applies to Claude Science, a beta feature that is not HIPAA eligible.